**Proxy-only egress: destinations the proxy must refuse**

Proxy-only egress (v2.1.277 or later) has the Claude apps gateway pass unresolved hostnames to the forward proxy, and while it is active the gateway doesn't check the address a proxied hostname resolves to. The proxy must refuse the following, both by name and by resolved address:

- Cloud metadata endpoints such as `169.254.169.254` and `metadata.google.internal`
- Link-local addresses
- The proxy host's own loopback
- The unspecified address, `0.0.0.0`